**How do I turn on Dispatch in the new Claude?**

*A friend told me about Dispatch in Cowork a while ago, and I finally want to try it. I can't find it anywhere.*

You can't turn it on, because Dispatch in Claude Cowork has been retired. It isn't available in the unified Claude experience, where chat and Cowork share a single conversation. The support article "What happened to Dispatch in Claude Cowork" (support.claude.com/en/articles/13947068) has more information about the retirement. Dispatch is one of a handful of exceptions: apart from the limits of the unified experience, Cowork's features are available from any conversation.